A nightly script that Nadia maintains logs only "request failed" and a status number when it can't read a service login from Claude Tag. She wants the log to say what actually went wrong.

The beta Get Bundle Credential endpoint of the Claude API, `GET /v1/organizations/claude_tag/bundles/{bundle_id}/credentials/{credential_id}`, puts its specific error code in the response body, at `error.details.error_code`. One such value is `api_key_scope_missing`, which comes with HTTP status 403. Nadia changes the script to parse the body and log that field next to the status. She keeps a fallback branch as well, because this endpoint, like any method of the API, can also return the Claude API's general HTTP errors.